**Recipe: a per-case writer in Python**

Goal: persist each finished case of an eval hill-climbing round (`/claude-api hillclimb`, default layout) for a Claude-powered app. A rep is one repeated run of a case.

```python
import json
from pathlib import Path

def save_case(variant_dir: Path, row: dict, turns: list) -> None:
    traces = variant_dir / "traces"
    traces.mkdir(parents=True, exist_ok=True)
    name = f"{row['prompt_id']}_rep{row['rep']}.json"
    (traces / name).write_text(json.dumps(turns))
    with open(variant_dir / "results.jsonl", "a") as f:
        f.write(json.dumps(row) + "\n")
```

Call `save_case` the moment a case finishes. Appending immediately means a crash leaves completed work on disk, as one line per (case, rep) pair marked by `prompt_id` and `rep`.

The `row` argument, complete:

```python
row = {"prompt_id": "case_17", "rep": 0, "prompt": "...full prompt text...",
       "tags": ["topic-a", "hard"],
       "grade": {"pass": 1, "quality": 7.2, "verbosity": 3.0},
       "explanation": {"quality": "Cites two sources; balanced."},
       "model": "claude-opus-5-6", "latency_s": 12.4,
       "tool_calls": 2, "web_searches": 1,
       "usage": {"input_tokens": 1200, "output_tokens": 480}}
```

Build `tags` with the grouping category first, since `tags[0]` is the primary grouping key. Pass the untruncated prompt, because the report displays `prompt`.

The `turns` argument is the verbatim conversation. Each turn needs `role` (one of `system`, `user`, `assistant`, `tool_call`, `tool_result`) and `content`, and may add `thinking` or `name`.

Pass the current round's directory as `variant_dir`, for instance `baseline/` or `v2/`. Traces then accumulate per round, and the analyzer that reads them between rounds can diff one case and rep across `baseline/` and `v2/` to see which behavior changed.